To get a comprehensive productivity report with visualizations, a team supplies Claude with two inputs. Velocity for the last sprint comes from the Linear MCP, and Claude Code figures are placed in the prompt as a JSON object, with example values such as 42 sessions and a total cost of 103.45. The ROI guide in anthropics/claude-code-monitoring-guide sends all of this through `claude -p`:

```bash
claude -p "Using the Linear MCP, analyze our team's velocity for the last sprint and combine with these Claude Code metrics:

{
  \"claude_code_sessions\": 42,
  \"total_cost\": 103.45,
  \"avg_session_duration\": \"28.5 minutes\",
  \"tool_acceptance_rates\": {\"Edit\": 0.81, \"MultiEdit\": 0.92}
}

Generate a comprehensive productivity report with visualizations."
```